A newsroom is setting up a fresh Linux server for a fact-checking agent that should remember trusted outlets from story to story. The provisioning script installs the software but creates no place for those remembered files.

Claude Managed Agents (beta, Claude API) keeps them in memory stores. On a self-hosted environment, the newsroom's worker process downloads each store into a directory under `/mnt/memory`. That parent directory must exist before the worker starts, and the user that the worker runs as must be able to write to it:

```bash
sudo mkdir -p /mnt/memory && sudo chown "$USER" /mnt/memory
```

`$USER` is the name of whoever runs the command, so the owner should be set to the worker's account if that differs. The script stops at the parent, since the worker creates each store's own directory. macOS hosts skip this command and need a different setup, because their root volume is read-only.